**The Code tab in Claude Desktop and the Claude Code CLI**

The Code tab is where Claude Code lives inside the Claude Desktop app. It runs the same underlying engine as the terminal-based Claude Code CLI and puts a graphical interface on top of it. The two can be used at once, on the same machine and the same project. The Code tab suits managing parallel sessions in one window, arranging panes side by side, and reviewing changes visually. The CLI is the better fit for scripting, for automation, and for people who prefer a terminal workflow.